An operations analyst named Farid checked his recurring report job right after his company moved Claude Desktop from a cloud provider to Claude Enterprise. It was set to ask him before acting. When he looked again later, the setting had changed by itself to not asking, and he hadn't touched it.

This is how a migrated scheduled task behaves. A task brought over from Claude (third-party), the app on the cloud provider, that uses folders or files on the computer arrives set to **Manually approve**. When Claude Desktop then moves it to the Claude Enterprise cloud, it switches to **Automatically approve**, provided the organization allows that mode. Either way, runs of a moved task read, change and run commands on files in its folders without waiting for approval, and delete files only after a person approves.